**Where do I find the sandbox's identifier after Claude runs code, and which parameter takes it back? Inside the tool definition?**

Both live at the top level, outside the tool definition. When Claude runs code with the code execution tool, the Claude API response includes a `container` object with the container's `id` and an `expires_at` timestamp. Send that `id` in the request's top-level `container` parameter to keep working in the same container; without it, each request starts in a new one. In the Python SDK:

```python
second = client.messages.create(
    model="claude-opus-5-6",
    max_tokens=4096,
    container=first.container.id,
    messages=[{"role": "user", "content": "List the files you created earlier"}],
    tools=[{"type": "code_execution_20250825", "name": "code_execution"}],
)
```

An expired container returns an error. Resend the request without `container` to get a new one.